Seven of Anthropic's eight SDK repositories (Python, TypeScript, Java, Go, Ruby, C# and PHP) carry refusal-fallback examples, also known as `fallbacks` examples. One repository offers runnable programs in its `examples/` directory yet has none on refusal fallback, so a search there for sample middleware registration, fallback state or `fallbacks` parameter programs comes up empty. That repository is `anthropic-sdk-rust`, home of the Rust SDK.